Automation scenarios call for an agentic coding tool that can run as a headless command-line (CLI) tool, and the other ways of running one are working in a terminal or integrating with an IDE. Enterprise development teams need this range of deployment options, according to Anthropic's Code Modernization Playbook, which covers the topic under the heading "Running anywhere: flexible deployment."